An IT team running helpdesk agents on a self-hosted Claude Managed Agents server is tired of copying a Microsoft Foundry key between environments. The company already manages application identities in Azure and wants the server to sign in as one.

With `inference.provider` set to `foundry`, the server can authenticate through Microsoft Entra ID. You select it by leaving `ANTHROPIC_FOUNDRY_API_KEY` unset. The server then obtains a token for one of three identity types:

* A service principal, configured with `AZURE_TENANT_ID`, `AZURE_CLIENT_ID`, and `AZURE_CLIENT_SECRET`.
* A workload identity on Azure Kubernetes Service.
* A managed identity.

Whichever type the team picks needs an Azure role on the Foundry resource that allows calls to its model deployments.

The install affects the choice. On Docker Compose, the three service principal variables are passed to the server. The Kubernetes server chart passes no Azure variables, so a cluster uses workload identity.